**The division of labour between the SDK and your browser driver**

Claude's browser use tool lets a model such as `claude-opus-5-6` navigate, read and interact with webpages, and something on your side has to operate the browser. In the Python and TypeScript SDKs, that component is called a driver. The browser toolset class behind it is in beta. The SDK runs the checks you configure, hands each call that passes to the driver, and builds the `tool_result` from whatever the driver returns.

Writing a driver by hand is an advanced case, but the class can be small. It extends `BetaAbstractBrowserToolset20260801` and holds a `backend`, which is your own wrapper around a browser automation library such as Playwright. A compact example, `MyBrowser`, contains three action members, a `close` override and a state report.

Each action member receives a `BetaToolsetCallContext` and one typed input:

| Member | Input | Return value |
|---|---|---|
| `navigate` | `BetaBrowserNavigateInput` | `BetaBrowserNavigateResult` |
| `screenshot` | `BetaBrowserScreenshotInput` | `BetaScreenshotResult` |
| `left_click` | `BetaBrowserLeftClickInput` | nothing |

Every one of these inputs has a `tab_id`, and the driver passes it through to the backend.

The state report is required of every driver. Its `tabs` part lists each open tab with `tab_id`, `title`, `url` and a boolean `active`, which is true for the tab whose id equals the backend's active tab. Its `state_changes` part describes what changed since the previous report. Python represents the report as a `BetaBrowserState` containing `BetaBrowserStateTabEntryParam` entries.

Shutdown is shared work as well. The base class closes first, so that no call is still using the browser at the moment it closes, and the driver then releases its backend:

```python
def close(self) -> None:
    super().close()
    if not self.backend.closed:
        self.backend.close()
```